**What does Claude actually look for in my emails when it builds a voice profile in the Small Business plugin?**

The `voice-profile.md` file in Anthropic's Small Business plugin names ten traits to extract from an owner's writing:

1. The exact greeting.
2. The exact sign-off, including whether the name is full or first only.
3. Sentence length.
4. Use of contractions, such as "I'll" versus "I will".
5. How often exclamation marks appear.
6. Directness, meaning whether the ask comes in line 2 or line 6.
7. Product language, or what the owner calls their own service.
8. Regionalisms and trade slang.
9. Formality: first names, titles or neither.
10. Never-dos, the words and structures absent from every sample.